Halfway through refactoring a lab's data-cleaning scripts, Mei notices that the remote link to her Claude Code session is gone. She fears the whole session died with it, and she can't tell why it happened.

When Claude Code stops Remote Control because it couldn't refresh her claude.ai login, only Remote Control ends. Her local session keeps running without it. Claude Code shows the reason in two places: a warning, and a transcript line that starts with `Remote Control disconnected`. The cause sits in the middle of that line:

```text
Remote Control disconnected — OAuth token unavailable — run /login to restore Remote Control
```

Here the cause is `OAuth token unavailable`, and the end of the line gives the recovery step. Mei can keep working locally, read the middle part to learn what failed, and run `/login` when she wants Remote Control back.